# Diagnosing a support ticket: the Claude in Chrome side panel is still the classic one

**Ticket:** "My Claude in Chrome side panel isn't a Cowork session. A friend at another company says theirs saves sessions to history and uses their skills."

The friend is describing the side panel running as a Claude Cowork session. In that mode, sessions are kept in the user's history, move with the user across surfaces, and support the user's skills, plugins and connectors. Work through these questions to see why this user has the classic panel.

**1. Which plan is the user on?** On Pro, Max, Ultra and Team plans, the side panel runs as a Cowork session. On Enterprise, it does so only once the organization has enabled it. An Enterprise user whose organization hasn't done so has the classic side panel, and the organization's existing settings continue to apply to it unchanged.

**2. Is Cowork in the cloud enabled?** An owner turns it on in **Organization settings > Cowork**. For an Enterprise organization that already uses Claude in Chrome, this step is enough, and the Cowork side panel then shows up for users automatically.

**3. Is the HIPAA configuration applied to Claude Code (local mode) and Cowork (local mode)?** With that configuration, Cowork in the cloud isn't available, so the classic side panel is what users keep.

**What not to suggest:** reinstalling the extension. The switch depends on an organization setting, and existing users don't need to reinstall anything to receive the Cowork side panel.